**A basic List Sessions request with curl**

List Sessions, the Managed Agents beta endpoint `GET /v1/sessions`, can be called on the Claude API with curl and three headers. `anthropic-version` is set to `2026-10-21`, `anthropic-beta` is set to `managed-agents-2026-04-01`, and `Authorization` carries the API key as a Bearer token read from the `ANTHROPIC_API_KEY` environment variable.

```bash
curl https://api.anthropic.com/v1/sessions \
    -H 'anthropic-version: 2026-10-21' \
    -H 'anthropic-beta: managed-agents-2026-04-01' \
    -H "Authorization: Bearer $ANTHROPIC_API_KEY"
```